**Group information in Claude Compliance API responses**

Group information in the Claude Compliance API is described by a pair of response objects, not by a single one. Anthropic's Groups reference page attaches the same line, "Group information for compliance responses.", to each member of the pair, so the description alone does not tell them apart. Their names do: one is called `GroupListResponse`, and the other is called `GroupRetrieveResponse`.